**The agent works locally, but the deployed service can't locate Claude Code**

What to check first depends on which Claude Agent SDK you use. For a TypeScript service, verify that the image was built with the SDK's optional dependencies and that the file named by `pathToClaudeCodeExecutable` is really in the image. For a Python service, compare the `PATH` supplied by the container or service manager with the one in your shell, because a mismatch hides the install. These are the causes of the "Claude Code not found" failure at start.